# Retention horizons in the Compliance API: a textbook overview

A retention horizon is the point after which a piece of data can no longer be retrieved. Claude's Compliance API has six, and they answer to different parties.

Activity Feed records are the simplest case: Anthropic sets their lifetime at 6 years. Local session transcripts, which come from sessions on users' machines, are likewise under Anthropic's control by default, and pass to the organization's control when it sets a custom period. Chat, file and project content follows the organization's claude.ai retention policy, although a user can delete it sooner.

Sessions that run in the cloud form two further categories, and neither has a default period. Remote session transcripts other than Claude Tag are controlled by users by default; the organization's retention policy also applies to sessions that Claude starts from a chat. Claude Tag session transcripts are controlled by the organization and share the fate of their channel or workspace. Removing a channel, deleting it in Slack, or disconnecting a Slack workspace deletes them, after which the Compliance API cannot return them. An organization that must keep these transcripts exports them to its own archive as it ingests them.

The sixth category is content hard-deleted through the Compliance API. The caller of the `DELETE` endpoint decides, and nothing is retained.

These horizons determine storage design. The normal arrangement is to retrieve data directly from the API when it is needed and to avoid a parallel copy. A separate archive is warranted when data has to outlive its retention period or its deletion. Timing is then fixed by a single limit: the API cannot return what retention has removed or what has been deleted, so the export has to come first.